Halfway through planning a vegetable bed, a user of a garden-design app gets an error screen. The developer's logs show that the Claude API rejected the request with a 400 `invalid_request_error`:

```text
messages.{i}.content.{j}: Invalid `signature` in `thinking` block. The block is bound to a different conversation. Remove the block, or set `thinking.block_binding.prefix_mismatch_behavior` to "drop_block".
```

A thinking block holds Claude's reasoning, and the app sends it back as part of the history. This error means that one such block failed the prefix check, which concerns what comes before the block in the request. The opening `messages.{i}.content.{j}` gives the position of the first block that failed.

To find the cause, the developer pulls the request that was sent when the model produced that block and sets it beside the rejected one. Three things need comparing: `system`, `tools`, and the messages that precede the block.